Style notes for a novel-editing assistant live in a text file that its developer copies by hand onto whichever company server runs the Claude agent's commands. He wants something sturdier.

Memory stores fit, and they work with self-hosted sandboxes, the beta Claude Managed Agents feature that runs tool calls on infrastructure you control. Anthropic stores the memory store; his worker, the process that claims sessions from the queue, downloads it, and the sandbox holds a copy for the session. Adopting them involves three jobs:

1. Prepare the host.
2. Configure sync.
3. Handle read-only stores and conflicts.

He should not attach the notes as a `file` resource instead. Self-hosted sandboxes support `memory_store` resources only, and the API rejects a session that includes a `file` or `github_repository` resource with a 400 error.